Customer complaints and criticism themes found in reviews feed the weaknesses part of a competitor profile in Anthropic's Marketing plugin, together with vulnerable areas and gaps in messaging or positioning. The content strategy part instead notes how often the competitor blogs and on what, the formats it produces (ebooks, webinars, case studies, tools), its social media approach, thought leadership themes and apparent SEO targets. The competitive-brief skill lays out both parts.